**Which Claude projects survive a migration**

Rafael teaches at a language school that has adopted Claude Team. In his personal Claude account he keeps one project per course, and Anthropic recently switched one of them to the new version of projects (beta). He wants to know whether he must rebuild them all.

Most will carry over. Migrating a personal account to a Team or Enterprise organization moves projects, project instructions, and files, including projects created through or used with Cowork.

Projects on the new version of projects (beta) are the exception: they don't move, and neither do the chats in them. For a project that Anthropic switched to the new version, only the earlier version moves. It arrives as an archived project holding the chats from before the switch. Rafael should save what he needs from the switched project before clicking "Move now," because the move can't be reversed.